Before resuming an archived `claude-mythos-5-2` conversation, check which account will send it. Only the account that produced the conversation, or one linked to it, keeps the reasoning, because the API discards blocks that came from any other account. Check the stored content too. Each Claude Mythos 5.2 `thinking` block, empty ones included, should go back on every turn exactly as it was received.